**`ANTHROPIC_API_KEY` in the Claude Cookbook LlamaIndex RAG notebook**

`ANTHROPIC_API_KEY` is the environment variable that holds the Claude API key in the Claude Cookbook notebook "RAG pipeline with LlamaIndex" (Python, March 1, 2024). The notebook sets it through Python's `os.environ` before it creates the Claude LLM for its retrieval-augmented generation (RAG) pipeline. The string "YOUR Claude API KEY" is a placeholder that the reader replaces with a real key.

```python
import os
os.environ["ANTHROPIC_API_KEY"] = "YOUR Claude API KEY"
```